A bookstore's back office shows a PHP dashboard of every message batch the shop has submitted to Claude for writing catalog blurbs. The developer has started a hand-written loop that asks for one chunk of results, works out where it stopped, and asks for the next chunk.

That bookkeeping is unnecessary. List methods in the Claude API are paginated, meaning results come back one page at a time, and the Anthropic PHP SDK attaches auto-paginating iterators to each list response. The developer makes one list call and lets the SDK request the following pages:

```php
$client = new Client();

$page = $client->beta->messages->batches->list(limit: 20);

foreach ($page->pagingEachItem() as $item) {
    echo $item->id, PHP_EOL;
}
```

The example uses the beta batches list method. The `foreach` over `pagingEachItem()` takes the place of the home-made loop, and the dashboard code never requests a successive page itself.